**Q: `from anthropic import HUMAN_PROMPT, AI_PROMPT` stopped working after I installed 1.x of the Python SDK. Where did they move? I'm on Bedrock, if that matters.**

They were removed, along with the rest of Text Completions, the older prompt-string interface at `/v1/complete`. Version 1.x of the `anthropic` Python SDK drops `client.completions.create()`, the `Completion` types, and the `anthropic.HUMAN_PROMPT` and `anthropic.AI_PROMPT` constants. Being on Bedrock offers no exception, as the removal covers `AnthropicBedrock` too.

Every completions call has to be ported to the Messages API through `client.messages.create()`. Set aside real time for it: nearly all of the 0.x to 1.x upgrade consists of mechanical edits, and this port is the one non-mechanical change.